A product manager at a health software company has customers in Sydney and in Chicago, and she wonders whether one Claude tool can handle the clinical vocabulary as each country publishes it. The SNOMED CT Terminology connector works across all SNOMED CT editions available on the connected backend, including the International, US and Australian editions. SNOMED CT is a clinical terminology used in electronic health records. The condition matters for her planning: coverage depends on which editions the connected backend makes available, and the three named editions are given as included examples. The US and Australian editions match her two markets, and the International edition is named alongside them.